Helping Claude understand how work gets done at a company is a goal that Glean names in its Claude Marketplace listing. Glean's approach is to link a company's knowledge to the people, the projects and the decisions that stand behind it. The part of the Glean platform that makes these links is called the Enterprise Graph.